**Q: In a sentence or two, what does `budget_tokens` do in a Claude request, and do I need it?**

`budget_tokens` belongs to extended thinking, a special case of thinking meant for earlier Claude models. You put a fixed token budget on each Messages API request, and the model reasons against that budget before it begins writing its answer. You need it in one situation only: when you want thinking from a model that has no adaptive thinking. Otherwise you can skip it. Extended thinking is deprecated, and Claude 4.7 and later models return a 400 error for requests that use it.